**Q: Does the parameter strategy in the bio-research plugin check against published work, or is it all self-reflection?**

It includes a literature step. Phase 9 of the Parameter Fixation Strategy reference in Anthropic's bio-research plugin, the Literature Reality Check, uses PubMed to see how others decided which project choices to fix. It calls for three searches. The first looks at successful projects in your area: what they fixed, what they let float, and whether they pivoted from their initial choices. The second looks at failed or stalled projects, often found in discussion sections or preprints, and asks whether they over-constrained and which parameters trapped them. The third looks at method papers to learn how technology developers chose applications.